**Can I create a session first and fill in its metadata afterward?**

*Our flow on self-hosted Claude Managed Agents creates the session right away and attaches a team key once a lookup finishes. The platform group just configured the server to forward that key to get short-lived gateway tokens. Does our flow still work?*

Not for that key. When a self-hosted server forwards session metadata keys to get short-lived gateway tokens, those keys have to be set when the session is created. An update that adds, changes, or removes a forwarded key returns a `400` error, and your late attach counts as adding one.

Run the lookup first and include the key in the create request. Ask the platform group for the full list of forwarded keys, since the rule covers each of them.